Kwame, a rotation student, has two scores from a labmate's integration run. One is described as good when large and the other as good when small, and he cannot remember which is which. Both are LISI scores, and LISI stands for Local Inverse Simpson's Index. According to the sysVI batch-correction reference in the scvi-tools skill (bio-research plugin, anthropics/knowledge-work-plugins), the two point in opposite directions.

For batch LISI, a higher value means better mixing of systems, where a system is a technology, study or lab source such as 10x or Smart-seq2. For cell type LISI, a lower value means better preservation of cell types.

The pattern Kwame hopes to see is therefore a high batch LISI together with a low cell type LISI. A low batch LISI would mean weaker mixing of systems, and a high cell type LISI would mean weaker preservation of cell types.